**Troubleshooting: the model lost its MCP state handle**

*Applies to:* Model Context Protocol (MCP) servers that follow SEP-2567 (created 2026-03-11) and keep cross-call state behind explicit handles, such as a `basket_abc123` returned by `create_basket()`.

**Symptom.** A call to `add_item(basket_id, ...)` fails, or the model no longer knows which basket it was filling.

**Background.** With implicit sessions the server tracked the identifier. With explicit IDs the model carries it into each relevant call, and SEP-2567 lists two ways for that to go wrong.

**Check 1: is the ID slightly wrong?** Compare the value in the failing call with the one in the original tool result. A hallucinated near-match is the first failure mode. SEP-2567 argues that the models current when it was written already carried opaque identifiers reliably, including file paths, URLs, commit hashes, PR numbers and UUIDs from earlier tool calls.

**Check 2: was the conversation compacted?** Compaction summarizes a conversation and discards part of it, and the handle may have been in the discarded part. SEP-2567 calls this the harder case but notes that it affects any long-horizon state. A compactor that drops live tool-call results would also make the model forget the contents of a session-scoped cart.

**Usually not the cause: a restart or reload.** Handles appear in tool results, so they belong to the chat transcript, and a client that persists its chats persists them too. Reopening the conversation after an app restart, after a page reload or on another device shows the model the handle again, with no extra resumption machinery. That behavior is consistent across clients. Session-based state was weaker on this point, because the client had to store `Mcp-Session-Id` out of band and resend it, which almost no clients did.